# Review Comments on an Internal Claude Managed Agents FAQ

A colleague drafted a short FAQ about Claude Managed Agents, Anthropic's managed agent harness, which is in beta. Four statements need correcting before it is published.

**Draft: "Managed Agents is covered by Zero Data Retention (ZDR)."**
This is wrong for the general case. Sessions, the running agent instances, are stateful resources whose data is stored server-side, so the product is not currently ZDR eligible. Add the one exception: self-hosted Claude Managed Agents under Legacy ZDR, where the customer runs the whole service and holds that data.

**Draft: "Some sub-features may qualify under a HIPAA Business Associate Agreement (BAA)."**
Remove this line. Managed Agents is not currently eligible for BAA coverage, and that status holds for all of its sub-features.

**Draft: "A self-hosted sandbox lets an organization with HIPAA readiness enabled use the product."**
A self-hosted sandbox runs sessions on your own infrastructure, but it carries the same requirement as a cloud sandbox. Each needs an organization that does not have HIPAA readiness enabled.

**Draft: "The data handling status concerns only `/v1/sessions`."**
The list is longer. Not eligible for ZDR and not eligible for HIPAA is the status for `/v1/agents` and `/v1/environments` as well as `/v1/sessions`.

**Suggested addition.** Readers will ask how long data stays. State that transcripts persist until they are deleted, and that sessions and uploaded files are deleted separately through the API, whenever the developer chooses.